`ToolBash20250124` is the class that Java and C# use to declare the Claude API's bash tool. In Java it comes from `com.anthropic.models.messages` and is built with a builder:

```java
.addTool(ToolBash20250124.builder().build())
```

In C# it comes from the `Anthropic.Models.Messages` namespace and is constructed directly:

```csharp
Tools = [new ToolBash20250124()]
```

Python, TypeScript, Ruby and cURL declare the same tool with a plain object that holds only the type and the name:

```json
{"type": "bash_20250124", "name": "bash"}
```